Because employment rules differ from one state or country to the next, Anthropic's employment-legal plugin (in the claude-for-legal repository) needs a record of which rules apply where the company has employees. Claude builds that record as a table with a row per state or country and the columns Jurisdiction, Special rules and Auto-escalate. The plugin's `cold-start-interview` skill produces this jurisdiction table during setup and describes it as its core output.